**Producing `.mcp.json` without writing it by hand**

A project's `.mcp.json` lists shared Model Context Protocol (MCP) servers under an `mcpServers` key. An HTTP server named `shared-server` looks like this:

```json
{"mcpServers": {"shared-server": {"type": "http", "url": "https://example.com/mcp"}}}
```

You don't have to type that structure yourself. Claude Code generates the file if it is missing and updates it if it exists when you add the server at project scope with this command:

```bash
claude mcp add --transport http shared-server --scope project https://example.com/mcp
```